**Resuming after a deliberate fix to the runner script**

A developer hill-climbing a Claude app corrects a bug in the eval's runner script, and the next round refuses to begin. That refusal is intended: a visible halt is preferred to an eval that changed without anyone's review. Because the script is one of the harness files listed in `_state.json.harness_paths`, the user has to sign off on its new contents. In the `/claude-api hillclimb` workflow, the user does so by running the runner with the `--approve-harness` flag.